Editors using a newsroom fact-checking agent want each verdict as it lands, even while other checks on the article continue. The developer plans a tool that posts a note in the editor's chat and needs to know how to wire it in.

The checks are async tools on the Claude Messages API. A report that Claude writes just before calling `wait` can, on some models, arrive as an empty `thinking` block, which is why the tool helps. Setup has two steps:

1. Declare the messaging tool in `tools` on the first request, as with the wait tool.
2. In the system prompt, tell Claude when to use it and when not to.

```text
When you report on one check and then wait for another, send the report with send_to_user. When no call is running, reply in ordinary text.
```

The tool raises the odds of delivery, but Claude can still write text and then call `wait`.